Inference and resource requests on Claude Platform on AWS must carry a workspace header that has no place in Amazon Bedrock calls. It isn't applicable on `bedrock-mantle`, where the Messages API is served, or on `bedrock-runtime`, home of Converse and InvokeModel. When you port code from Bedrock, the required header to add is `anthropic-workspace-id`.